**True or false: five claims about IAM on Claude Platform on AWS**

*1. Denying `aws-external-anthropic:Create*`, `Update*`, and `Delete*` makes telemetry destinations read-only.*
False. Workspaces can still be added and removed. Blocking all write routes under `/v1/organizations/telemetry_destinations` means denying six actions: `CreateAccountTelemetryDestination`, `UpdateAccountTelemetryDestination`, `DeleteAccountTelemetryDestination`, `TestAccountTelemetryDestination`, `AddTelemetryDestinationWorkspace`, and `RemoveTelemetryDestinationWorkspace`.

*2. `RemoveTelemetryDestinationWorkspace` can edit any destination's workspace list.*
False. It authorizes `DELETE /v1/organizations/telemetry_destinations/{id}/workspaces/{workspace_id}`, and `AddTelemetryDestinationWorkspace` authorizes `POST` on that route. Both act on the workspace in the route, and only where the destination's **Workspaces** option is **Selected**. An **All except** list is changed with `UpdateAccountTelemetryDestination`.

*3. A Developer in the Claude Console can see organization-wide cost even if IAM policies don't allow reading cost.*
True. A Claude Console session spans the organization rather than a single workspace, and some pages bypass IAM action checks. On those pages, both Claude Console roles, Admin and Developer, show the whole organization's usage, cost, and rate limits.

*4. Adding the `anthropic-beta` header to a request calls for a policy update.*
False. Beta variants of a route have no separate IAM action, because each action also authorizes requests that use the header.

*5. AWS CloudTrail treats all Claude Managed Agents actions as Data events.*
False. Vault and webhook actions are Management (control-plane) events. The remaining Claude Managed Agents actions are Data events, the class for high-volume, data-plane operations. Inference, batch, model, file, skill, user profile, and usage and cost actions are Data events too, as is every action that is not classified as Management.